HTTP 400 is the Claude Enterprise Analytics API's answer when an engagement or adoption request asks for a date whose data has not arrived, and the error names the most recent available day. Rely on that response instead of a fixed clock time, because freshness varies by query and data comes later on days when an upstream data pipeline runs late. Data that is still missing well past the typical 1-day lag usually points to a pipeline failure on Anthropic's side. Contact support if the gap persists.